**What do "Got" and "Needed one of" mean in this response?**

*New to the Claude Compliance API. My call came back with this:*

```json
{
  "error": {
    "type": "permission_error",
    "message": "Missing required scopes. Got: ['read:compliance_activities'] Needed one of: ['read:compliance_user_data', 'read:org_audit']"
  }
}
```

Scopes are the permissions that a key carries. A request made with a key that lacks the required scope returns a `permission_error`, and its message spells out both sides. "Got" lists what your key holds, here only `read:compliance_activities`. "Needed one of" lists what the request requires, here `read:compliance_user_data` or `read:org_audit`. Create a key that carries the missing scope, then resend. Use the message for your own diagnosis, but have code match on the status code and `error.type`, since the wording might change.